**Draup for Sales: an overview**

Draup for Sales is a plugin listed in the Claude marketplace at claude.com/marketplace/plugins/draup-for-sales. It serves B2B sellers, meaning people who sell to other businesses, and supplies what its listing calls account intelligence: priorities, buyers, signals, tech stack, deals and hiring for any company. An account, in this usage, is a company that a seller is researching. The information comes from Draup's proprietary data.

Draup's listing states the purpose in terms of workflow. The plugin brings Draup's account and market intelligence into an AI assistant so that sellers and account teams can research a company in the flow of work instead of switching between tools. A user asks about an account or an industry, and the answer is grounded in Draup's data.

Those two kinds of question correspond to two levels of coverage. At the level of a single company, one category of data is the account profile and its financials. This covers what the company does, where it operates, its revenue, and what it spends on IT and on R&D. Revenue is also broken down by business unit and by region.

The second level is the vertical, meaning an industry taken as a whole. Industry views in Draup for Sales show a vertical's top priorities, its IT spend, its outsourcing vendors and its top employers, along with the companies in it that are growing fast or shrinking. IT spend therefore appears at both levels, once for an individual account and once for an industry.